Every Monday, an analyst at a regional bakery chain copies ingredient costs into a spreadsheet, applies the company's margin rules and builds slides for store managers. The developer automating this wants a single Claude request to do all three jobs.

Agent Skills, which are folders of instructions, scripts and resources that extend Claude, can be combined in one Messages API request for a workflow like this. List each one in `container.skills`. Anthropic's pre-built Skills take type `anthropic` and uploaded ones take type `custom`, and both kinds can share the list. Skills require the code execution tool, so it goes in `tools`. In the Python SDK:

```python
client = anthropic.Anthropic()

response = client.messages.create(
    model="claude-opus-5-6",
    max_tokens=4096,
    container={
        "skills": [
            {"type": "anthropic", "skill_id": "xlsx", "version": "latest"},
            {"type": "anthropic", "skill_id": "pptx", "version": "latest"},
            {
                "type": "custom",
                "skill_id": "skill_01AbCdEfGhIjKlMnOpQrStUv",
                "version": "latest",
            },
        ]
    },
    messages=[
        {"role": "user", "content": "Analyze ingredient costs and build a slide deck"}
    ],
    tools=[{"type": "code_execution_20250825", "name": "code_execution"}],
)
```